**Retrospective: why the "Other" queue kept growing**

This is an illustrative review of a support desk whose traditional machine learning (ML) classifier sent more and more tickets to a catch-all queue named "Other."

*What happened.* Agents spent each morning re-sorting that queue by hand. Most of its tickets were outliers or were ambiguous, such as a message that complained about a delay and also asked to change an order. Traditional ML systems frequently mislabel inputs like these or default them to a catch-all category.

*Why it happened.* The classifier was a bag-of-words model, which works from the words in a ticket, supported by simple pattern matching and a great deal of feature engineering. Models of this kind often struggle with unstructured text. Nobody could say why a given ticket landed where it did, because many traditional ML models reveal little about how they decide.

*What Claude would change.* Claude classifies by content and context instead of depending on a strict ontological structure, and it excels when a class is defined by conditions rather than by examples. Its better reading of nuance can potentially reduce the misrouted or unclassified tickets that need manual handling, although that reduction is a possibility and not a promise. Claude can also attach a short explanation to each classification, so agents have grounds to trust the automation and to adjust it.

*First action item.* Before anything is automated with Claude, the team will investigate how routing works today:

- Which automated rules or workflows exist, and in what cases do they fail?
- What do agents do with edge cases and ambiguous tickets?
- How are tickets prioritized?
- What criteria determine the SLA (service level agreement) or service offering?
- Does routing pick the support tier or the product specialist?

The more the team learns about human handling of these cases, the better it can work with Claude on them.